**Checking my understanding of the LogRocket plugin for Claude Code: `find_sessions` narrows down which sessions to look at, and `watch_sessions` digs into a particular one. Correct?**

That's correct. The `find_sessions` tool filters sessions, and it can do so by user, URL, timeframe or events. The `watch_sessions` tool examines specific session details and user behavior. An example prompt in the LogRocket plugin's marketplace listing shows the second kind of request: "Watch the session for user jane@example.com and tell me what went wrong".